# How to Create a Zoom User with Email Activation

This procedure follows the `createUser` example in the Zoom plugin's "User and Meeting Creation Chain" guide (anthropics/knowledge-work-plugins repository).

**Prepare access.** The guide's prerequisites, which cover the whole user-then-meeting chain, are a Zoom app with Server-to-Server OAuth (recommended) or OAuth, the scopes `user:write:admin` and `meeting:write:admin`, and admin privileges on the Zoom account.

**Send the request.** The function uses axios to post a JSON body with an `action` field and a `user_info` object. The `type` field is 1 for Basic or 2 for Licensed, and this function falls back to 1. The password is optional.

```javascript
const response = await axios.post(
  'https://api.zoom.us/v2/users',
  {
    action: 'create',  // Sends activation email
    user_info: {
      email: userInfo.email,
      type: userInfo.type || 1,  // 1=Basic, 2=Licensed
      first_name: userInfo.firstName,
      last_name: userInfo.lastName,
      password: userInfo.password  // Optional
    }
  },
  {
    headers: {
      'Authorization': `Bearer ${accessToken}`,
      'Content-Type': 'application/json'
    }
  }
);
```

**Handle errors.** The example treats an HTTP 409 response as meaning that the user already exists and an HTTP 400 response as invalid user data. Any other error is rethrown.

```javascript
if (error.response?.status === 409) {
  throw new Error(`User ${userInfo.email} already exists`);
}
if (error.response?.status === 400) {
  throw new Error(`Invalid user data: ${error.response.data.message}`);
}
throw error;
```

**Expect a pending user.** The `create` action, which the guide describes as best for standard provisioning, emails the user an activation link. The function returns `status: 'pending'`, and the account becomes active only when the user clicks that link.